Teams that want Terraform to be the place where Claude Tag settings change can head off most edits in claude.ai and Slack, instead of letting the next apply revert them. Ask an organization owner to turn on Claude Tag read-only mode. The Terraform provider isn't blocked by it, so applies continue. This concerns Claude Enterprise organizations, the only ones with access to the beta Claude Tag API.